**Developer-initiated unlinking in Linked billing**

Developer-initiated unlinking ends a customer's Linked billing connection (Claude Platform, beta) from the app's side, by one of two routes. The back end can end it through the API, in which case Anthropic emails the customer's Admin and Billing members. Alternatively, an Admin of the developer's organization can unlink the customer in the Console, which generates no email. Anthropic doesn't guarantee sending or delivery even on the first route, so the app should notify the customer in both cases.